Keeping plans and documentation aligned with what a team is actually shipping is the stated purpose of one plugin in the Claude marketplace. Its listing says that it reaches this goal by letting Claude search a workspace, follow progress toward objectives, plan iterations, author and revise docs, and both create stories and update existing ones. The plugin is Shortcut, which works on a user's Shortcut workspace.